Customer-owned storage for Transcripts and Safety Correspondence in Enterprise Frontier Safeguards (in beta) delivers nothing while Anthropic can't write to it: you don't receive Transcripts or Safety Cases there. Transcripts are readable copies of prompts and responses, and Safety Correspondence covers Safety Cases, Safety Notices, and your Safety Case Responses. On Claude Platform and Claude Platform on AWS, a failure of this storage alone doesn't block requests.